**How `daily-production-report` prices losses**

Step 5 of the `daily-production-report` skill in the Claude for Manufacturing plugin turns losses into dollars with two multiplications: scrap × standard cost, and downtime × the plant's configured cost-per-hour. Scrap dollars are labelled where they are printed as an estimate at standard cost, as in "$180 scrap, estimated at standard cost", because they are exposure and not a booked loss. When there is no downtime rate, downtime dollars are reported as unknown, never $0.